At a materials research institute, the computing lead wants to see which scientists launch heavy off-machine jobs through Claude Science. The per-person answer is in List User Activity (`GET /v1/organizations/analytics/users`), which Claude Enterprise organizations can call with an API key that has the `read:analytics` scope.

The `science_metrics` object in each row contains `remote_compute_job_count`, the remote compute jobs launched from Claude Science sessions. Beside it are `delegation_count` (handoffs to a specialized agent), `message_count` (messages sent), `skills_used_count` (total skill invocations) and `distinct_session_count` (distinct Claude Science sessions). The session count needs care: in a date-range request using `starting_date` and `ending_date` it is approximate, with typical error under 2%, and on aggregated rows where a distinct count cannot be computed it is null.